The last `text` block of a Claude Opus 5.6 response is where a JSON structured output should be read. An earlier `text` block can contain unfinished JSON, so taking the first one is unsafe. Once the JSON is parsed, values should be looked up by key. The order of optional fields is not fixed, and in the input of a strict tool (a tool declared with `strict: true`), every field can arrive in any order.